Before approving a change that would make his nonprofit's Claude agent respond sooner, an operations lead has two questions for the volunteer developer. Does the faster setup carry its own price, and does it change how many requests they are allowed to make?

The change is message threads, a Messages API feature that Anthropic released in public beta on November 2, 2026, which lets an agent send only new messages after its first request. Anthropic states that standard Claude token rates apply and that existing rate limits apply as well. The nonprofit's tokens are priced as usual, and the limits it already works under stay in force. Token usage also stays the same, because Claude still reads the full conversation on every turn. The developer can add the `thread` parameter to the requests and plan around the same rates and limits as before.